**The `connector_request` object**

`connector_request` is the `type` of each item that List Connector Requests returns in the Claude API's Connectors API (beta, Claude Enterprise only). It groups members' requests for one connector in claude.ai's directory, and it nests two objects, `directory_connector` and `resolved_by`:

```json
{
  "blocked": true,
  "connector_id": "connector_id",
  "created_at": "2019-12-27T18:11:19.117Z",
  "directory_connector": {
    "id": "id",
    "description": "description",
    "directory_url": "directory_url",
    "name": "name",
    "type": "directory_connector",
    "url": "url"
  },
  "latest_requested_at": "2019-12-27T18:11:19.117Z",
  "resolution_id": "resolution_id",
  "resolved_at": "2019-12-27T18:11:19.117Z",
  "resolved_by": {
    "email_address": "email_address",
    "name": "name",
    "type": "user_actor",
    "user_id": "user_id"
  },
  "status": "approved",
  "type": "connector_request"
}
```